# How to list a Slack workspace's Claude Tag channels with Terraform

The Anthropic Terraform provider, published as `anthropics/anthropic`, includes a data source named `anthropic_beta_claude_tag_slack_channels`. It reads the Claude Tag channels of one Slack workspace. The provider is in public beta, so breaking changes may require configuration updates.

**1. Find Slack's workspace identifier.** The data source has a single required argument, `slack_workspace_id`, a string. Supply Slack's own identifier for the workspace, the value that appears as `slack.workspace_id` on a channel object and starts with `T`. The `id` of the workspace object is a different value and is not what this argument takes.

**2. Decide how many channels to fetch.** The optional number `max_items` sets the maximum number of items fetched. Omitting it, or setting it to 0, fetches everything.

**3. Write the block.**

```hcl
terraform {
  required_providers {
    anthropic = {
      source = "anthropics/anthropic"
    }
  }
}

data "anthropic_beta_claude_tag_slack_channels" "first_fifty" {
  slack_workspace_id = "T0123ABCD"
  max_items          = 50
}
```

**4. Leave the beta header to the data source.** It always sends `experimental-claude-tag-2026-10-21` in the `anthropic-beta` header. The optional `betas` argument, a list of strings, is for extra values. Those go out alongside the always-sent value and whatever the provider's own `betas` contains.

**5. Read the results.** After `terraform init` installs the provider from the Terraform Registry, the channels come back in the read-only `items` list. Each item carries six attributes: `id`, `created_at`, `updated_at`, `settings`, `slack` (Slack's own identifiers for the channel) and `sources` (the settings level each value in `settings` comes from).